`test-fixtures/corpus/threads/INC-2045.md` is a file in Anthropic's oncall-kit GitHub repository, a reference kit for putting Claude in a team's incident channel. Its heading marks it as "FICTIONAL — test fixture", so the incident it describes never happened. The made-up thread, dated 2026-06-03, begins with a `cert-expiry` alert firing. The invented responder first wonders whether it is one of the team's usual four incident patterns, finds that none match, and switches to diagnosing the problem from first principles.